Early guidance on how a study might be designed covers four points: a suggested study type such as RCT (randomized controlled trial) or single-arm, a recommended phase such as Phase 1, 2 or 3, suggestions for the primary endpoint based on similar trials, and sample size considerations that are only preliminary thoughts. Claude writes these under the study design heading of the research summary template, which belongs to the clinical-trial-protocol skill in Anthropic's anthropics/healthcare repository on GitHub.